**Two questions to settle before writing a single label**

A museum educator needs a ticketing page for school groups. The brief lists dates and prices but no wording, so someone has to write the headings, buttons and hints from scratch, and she doesn't want filler.

For this situation, the frontend-design skill in Anthropic's claude-plugins-official repository gives Claude a step to take before writing anything. Claude should ask what the design needs to say, and how it can best be said to help the person navigate the experience.

The reasoning comes from the skill's view that words exist in a design to make it easier to understand and use. For the museum page, the first question might point to visit dates and group sizes, and the second to wording that a teacher can follow from choosing a date to confirming the booking.